The Claude Code Base Action has three inputs that concern executables and dependencies. `path_to_claude_code_executable` points to a custom Claude Code executable, and a name given without a slash is looked up on `PATH` only. `path_to_bun_executable` does the equivalent job for a custom Bun executable. `use_node_cache`, which defaults to `'false'`, enables Node.js dependency caching for projects that have lock files.